**I keep big documents in a Claude project. Since they're already uploaded, they don't cost me usage credits, do they?**

They can. When documents stored in project files are used in a conversation, they count toward your context. Usage credits, the pay-as-you-go balance that Pro, Max, and Ultra subscribers draw on after reaching their included limits, apply to all tokens processed, and project content is part of that. So once you're running on credits, the project material a conversation uses is charged along with everything else. Storing frequently referenced documents in project knowledge is still recommended over re-uploading them.